A bioinformatician new to a chromatography group opens a converted data file and wants to know what the outermost layer should contain before he writes a parser for it.

The Field Classification Guide, part of the instrument-data-to-allotrope skill in Anthropic's bio-research plugin, lays out the hierarchy of the Allotrope Simple Model (ASM). At the root sits a `<technique>-aggregate-document`, where `<technique>` is a placeholder for the technique in question. That root has three children:

- `device-system-document`, which holds instrument hardware info
- `data-system-document`, which holds software and conversion info
- `<technique>-document[]`, an array whose entries hold per-run or per-sequence data

His parser can therefore read hardware details from `device-system-document` and software details from `data-system-document` directly under the root, then loop over the `<technique>-document[]` array to reach the data for each run or sequence.